Claude Enterprise is the only kind of organization with access to the Claude Tag API, which is currently a beta. When the API isn't enabled for an organization, each of its endpoints answers `404`. The check to make is whether your organization is a Claude Enterprise organization. A missing `anthropic-beta: experimental-claude-tag-2026-10-21` header produces the same `404` on every endpoint, so confirm that header as well.